# The Validation Model of the `validate-plugins` Action

The GitHub repository anthropics/claude-plugins-community contains `validate-plugins`, the canonical CI validation for Claude plugin marketplace repositories. It is a single composite action that runs every check, and it is built to be dropped into any `*-plugins` repo without modification.

## Where the schema comes from

The guiding design goal is zero schema maintenance. The marketplace and plugin schema has one source of truth: the Zod definition inside the `@anthropic-ai/claude-code` package. The action therefore installs that package fresh on every run and treats `claude plugin validate` as the canonical correctness check, which is step 20. No JSON Schema is vendored or fetched, so there is no copy to keep in sync.

## Three layers

1. **Canonical schema** is step 20. It tracks upstream, because the CLI is freshly installed each run.
2. **Security/policy** is step 11. It is static by design and does not track upstream.
3. **Per-plugin quality** is steps 30, 40 and 41, which clone, validate and parse auxiliary files. This layer tracks upstream through the same CLI.

## The policy floor

Step 11 exists because the organization wants rules that are intentionally stricter than the canonical schema. These rules, called invariants, are the organization's policy floor. Step 11 applies hardening rules I1–I9 to the full marketplace, and they cover:

- sort order
- duplicates
- description bounds
- https-only sources
- a required SHA pin
- filename match
- no direct edit
- existence of vendored paths
- no shell metacharacters

A marketplace can thus satisfy `claude plugin validate` at step 20 and still violate an invariant at step 11.